If Conditional Access policies block device-code sign-in, or the Entra ID app registration has **Allow public client flows** switched off, Claude Desktop on 3P can still sign users in to Microsoft Foundry through the system browser, with no code to enter. To prepare for it, add `http://127.0.0.1/callback` to the app registration under **Mobile and desktop applications**. Then select the flow by setting `inferenceFoundryAuthFlow` to `browser`.